**Where Claude Code points users who can't send feedback**

GitHub issues became the place that Claude Code suggests when organization policy blocks its feedback command. An organization admin had been the suggestion until version 2.1.302, released on October 16, 2026, replaced it. The revised text belongs to the message shown when the organization's policy has disabled `/feedback`.